**Q: I only care about the moments when my Claude Agent SDK agent writes or edits files. How do I keep my hook from dealing with other tools?**

Add a matcher when you register the hook. A matcher is an optional pattern that the Claude Agent SDK tests against the event's target, such as the tool name. The pattern `"Write|Edit"` filters a hook to only Write and Edit tool calls. In TypeScript it sits beside the callback list:

```typescript
import { HookCallback } from "@anthropic-ai/claude-agent-sdk";

const myHook: HookCallback = async (input, toolUseID, { signal }) => {
  return {};
};

const hooks = {
  PreToolUse: [{ matcher: "Write|Edit", hooks: [myHook] }]
};
```

Keep in mind that this pattern covers just those two tools: the hook doesn't run when Claude writes a file with a Bash command.